`storage_verification_failed` with an `encryption` check is what the Admin API attach request returns when a Google Cloud Storage bucket's default key differs from the key it had at activation. This applies to customer-owned storage in Enterprise Frontier Safeguards (EFS, a Claude Platform beta). The response is a 400 error: `error.details.error_code` is set to `storage_verification_failed`, and `error.details.failed_checks` contains the `encryption` check.